**The `mcp_oauth` block of a vault credential**

The Anthropic Terraform provider, which is in public beta, manages Claude Managed Agents resources as code. Its `anthropic_beta_vault_credential` resource represents a credential stored in a vault. When that credential authenticates to an MCP server with OAuth, its settings go in the `auth.mcp_oauth` block. The block has five arguments, all of them optional: `access_token_wo`, `access_token_wo_version`, `expires_at`, `mcp_server_url` and `refresh`.

The server is identified by `mcp_server_url`, a sensitive string that holds the URL of the MCP server the credential authenticates against. Terraform cannot update this URL in place. A different value destroys the credential and creates a new one.

The OAuth access token sent to that server goes in `access_token_wo`. This string is sensitive and write-only, which means that Terraform never keeps it in state or shows it in plan output, and setting it needs Terraform 1.11 or later. Since Terraform holds no copy of the token, it has no way to notice a new one. The companion argument `access_token_wo_version` fills that gap. It takes any number, and changing the number sends the configured token to the API in place.

The token's lifetime is recorded in `expires_at`, an RFC 3339 timestamp that must be in the future. It does not follow the token automatically: a new `access_token_wo` keeps the old expiry unless `expires_at` is also set to the new token's expiry.

Finally, `refresh` holds the refresh token configuration, if the credential supports token refresh. This nested block cannot be added or removed in place. Configuring it on an existing credential, or removing it from one, destroys and re-creates the resource.